**Q: I remember Claude Code fixing the problem where a cloud session stayed asleep after its container restarted and lost my `/loop`. So Claude gets told about the lost wakeup now, right?**

That fix was rolled back. Claude Code 2.1.290 had addressed cloud sessions staying asleep after a container restart lost a pending `/loop` wakeup or scheduled task. Claude Code 2.1.293, released October 7, 2026, reverted that fix. After the revert, when a container restart loses a pending `/loop` wakeup or a scheduled task, Claude is no longer told about it, and the cloud session stays asleep. If you were counting on the 2.1.290 behavior to get a cloud session going again after a restart, 2.1.293 took it away for both `/loop` wakeups and scheduled tasks.